**I looked up "Progress updates between tool calls" in the thinking docs to learn how to send interim job output. It seems to be about something else?**

Yes. The same phrase covers two things. In Claude's thinking and model migration documentation, a progress update is a note that Claude itself writes between tool calls. That topic covers the models and settings for which text written before a tool call can come back as a `thinking` block.

With Claude API async tools, a progress update is a result that your application sends for a call, in a `tool_result` block. For interim job output, you want the async tools meaning. The thinking topic is the one to read when Claude's own text before a tool call, including `wait`, isn't reaching your interface.